**SSH session in Claude Desktop, setup failed, message has `[CLI_UNRESPONSIVE]` in it. Fix?**

Wait a minute, then try again. That is the step for `[CLI_UNRESPONSIVE]`.

The code appears in square brackets in a remote setup failure message, such as `Remote setup failed` or `Claude Code won’t start on <host>`. Messages in this group mean that the SSH login succeeded, but Claude Desktop couldn't copy Claude Code to `~/.claude/remote/` on the remote machine or start it there. If the message returns after you've waited and retried, send the machine's administrator the full message, with the code included, together with Desktop's logs.